A desktop engineer documenting a Windows and Mac fleet wanted to know where the sign-in secret ends up when employees log in through the operating system's own account handling. The fleet runs Claude Desktop on 3P with Microsoft Foundry, and `inferenceFoundryAuthFlow` is set to `broker`.

With the broker flow of in-app Entra ID sign-in, the operating system's identity broker holds the credential. Claude Desktop stores only a reference to the signed-in account. The broker is Web Account Manager on Windows or Company Portal on macOS, and the flow does not work on Linux. This differs from the device-code and browser flows, where the app itself stores an encrypted refresh token in Keychain or with DPAPI. If the broker can no longer renew the token silently, the app shows a **Sign in again** prompt.